**`batch_size = 128` in the Claude Cookbook `VectorDB` class**

`batch_size` sets how many texts go into each embedding call inside `VectorDB`, the Python vector store in the Claude Cookbook guide "Classification with Claude". It is 128. A list comprehension steps through `texts` in slices of that length and sends each slice to `self.client.embed`, where `self.client` is a `voyageai.Client` and the model is `voyage-2`. The outcome is a list of batches, which a second comprehension flattens into one list of embeddings. This lets the class embed more than 128 documents.

```python
texts = [item["text"] for item in data]
batch_size = 128
result = [
    self.client.embed(texts[i : i + batch_size], model="voyage-2").embeddings
    for i in range(0, len(texts), batch_size)
]
self.embeddings = [embedding for batch in result for embedding in batch]
```